**Q: Amazon Bedrock, InvokeModel, Claude Mythos 5.2. Must we rewrite our `computer_20251124` integration before upgrading?**

No. Amazon Bedrock is the one platform where Claude Mythos 5.2 and Claude Fable 5.2 still accept the earlier `computer_20251124` computer use tool. With the InvokeModel API, the beta flag goes in the request body, as an entry in the `anthropic_beta` array:

```json
{
  "anthropic_beta": ["computer-use-2025-11-24"]
}
```

That fragment sits alongside the rest of your request body. The exception doesn't travel with your code. If you send the same `computer_20251124` declaration to either model on any other platform, the request returns a 400 `invalid_request_error`. On those platforms, computer use for both models goes through the `computer_toolset_20260801` toolset.